IONOS Cloud MCP is a plugin that appears in the Claude marketplace. Its listing describes its job in one line: "Inspect and manage IONOS CLOUD infrastructure via MCP." The plugin therefore covers two kinds of work, looking at IONOS CLOUD infrastructure and managing it, and it does both through MCP. The marketplace page carries an "Add to Claude" button for the plugin.